Adaptive thinking, the stable Claude Platform feature in which Claude determines per request whether and how much to think, supports these models:

- Fable: `claude-fable-5-2`, `claude-fable-5-1`, `claude-fable-5`
- Mythos: `claude-mythos-5-2`, `claude-mythos-5-1`, `claude-mythos-5`, `claude-mythos-preview`
- Opus: `claude-opus-5-6`, `claude-opus-5-5`, `claude-opus-5`, `claude-opus-4-8`, `claude-opus-4-7`, `claude-opus-4-6`
- Sonnet: `claude-sonnet-5-6`, `claude-sonnet-5-5`, `claude-sonnet-5`, `claude-sonnet-4-6`
- Haiku: `claude-haiku-5-5`

That makes 18 supported models across five families.